Avoiding one app for clients, another for proposals and others for projects, time and invoices is the purpose that Bonsai gives for its product. All five are kept in a single place instead. The audience named is freelancers, solopreneurs (one-person business owners) and consultants. Bonsai presents itself this way, as an all-in-one CRM (customer relationship management) and business tool, on its plugin page in the Claude marketplace.